When a shopping or merchant agent built on the anthropics/commerce-agents reference packages needs one more capability, such as order care for shoppers or campaigns for merchants, three pieces of work follow. The skill for that flow has to be copied from the reference, the tools it calls have to be wired, and starter eval cases have to be written. In the commerce-builder plugin for Claude Code, the command that carries out all three for one flow at a time is `/add-commerce-flow`, invoked with the flow name as its argument.